**Memo to a new teammate who will be running our dreams**

Welcome aboard. You are inheriting our dreams, the asynchronous Claude Managed Agents jobs (research preview) that read a memory store and earlier sessions and write a tidier store. Four habits will save you trouble.

Budget real time. A dream typically needs minutes to a few hours, and the number of input transcripts drives that. Our Python worker waits like this:

```python
while dream.status in ("pending", "running"):
    time.sleep(10)
    dream = client.beta.dreams.retrieve(dream.id)
    print(f"status={dream.status} input_tokens={dream.usage.input_tokens}")
```

Leave the inputs alone for that whole window. The API will let you delete an input session, or archive or delete the input store, because its 400 guard applies only to archiving the active dream. You find out afterward, when the dream fails with `input_session_unavailable` or `input_memory_store_unavailable`.

Read `error.type` before retrying anything. If it says `input_memory_store_too_large`, the store exceeds the pipeline's size limit. A `timeout` means the runtime budget was exceeded. With `memory_store_org_limit_exceeded`, our organization hit its cap on memory stores while the pipeline was provisioning working storage. Unclassified pipeline failures arrive as `internal_error`, and other values are possible because the documented list is not complete.

Finally, distrust the first token figures after a cancel. In-flight work can keep moving `usage` for a few seconds, so retrieve the dream repeatedly and record the count once it stops changing.